`load_dotenv()` and `Anthropic()` are the two Python calls that prepare a notebook for requests to the Anthropic API. `load_dotenv()`, imported from `dotenv` (installed as the `python-dotenv` package), loads the environment variables stored in a `.env` file, including `ANTHROPIC_API_KEY`. `Anthropic()`, imported from the `anthropic` SDK, then creates the API client that sends requests to Claude. The `.env` file is loaded first and the client is created after it:

```python
from dotenv import load_dotenv
load_dotenv()

from anthropic import Anthropic

client = Anthropic()
```